`BetaWorkspace` is the object that Archive Workspace, an endpoint in the Claude API's beta organization API, returns on success with HTTP status 200. Its `type` is `"workspace"`, its `id` looks like `wrkspc_01AbCdEfGhJkLmNpQrStUvWx`, and it carries an `archived_at` timestamp. An excerpt of an example response:

```json
{
  "id": "wrkspc_01AbCdEfGhJkLmNpQrStUvWx",
  "archived_at": "2024-11-01T23:59:27.427722Z",
  "type": "workspace"
}
```